**Why would enabling async tools raise token usage in Claude Managed Agents? I haven't added any tools to my agent.**

You haven't, but the server provides two of its own. In a session with async tools (Managed Agents beta), the agent makes tool calls from short scripts, and it uses one server-provided tool to start scripts and another to wait. The definitions of both count toward the input tokens of every model request.

Extra requests are the second source. Whenever a script gives output, the agent can read that output in a new model request. To limit the cost, set a session budget in the request that creates the session, because it can't be added later.